Gabriel tinkers with embedded hardware and usually has a probe in one hand. He speaks to the Claude Code CLI by holding `Space`, then has to reach for `Enter` every time to send the message.

That is the default for voice dictation's hold mode: on release, Claude Code inserts the transcript and waits for `Enter`. Setting `"autoSubmit": true` in the `voice` object of his user settings file sends the prompt automatically when he releases the key:

```json
{
  "voice": {
    "enabled": true,
    "autoSubmit": true
  }
}
```

Automatic sending happens only when the transcript is at least three words long, so a shorter one still needs `Enter`. In shell mode, Claude Code v2.1.333 or later inserts the transcript and waits for `Enter` even with `autoSubmit` on.